# How mcp-proxy finds the upstream for a request

An Anthropic MCP tunnel lets Claude reach a private MCP server over an outbound-only connection. In the Docker quickstart run by the mcp-tunnels plugin's `/create-docker-mcp-tunnel` command, two containers handle each request: cloudflared, the tunnel agent, and mcp-proxy, Anthropic's proxy, which routes by hostname.

The agent holds the outbound connection. Its Compose service lists `TUNNEL_TOKEN` under `environment` without a value, which passes the variable through from the `.env` file. The service also sets `network_mode: "service:mcp-proxy"`, so both containers share one network namespace and `localhost:8080` inside cloudflared arrives at the proxy.

The proxy's behavior comes from `config/mcp-proxy.yaml`:

```yaml
listen_addr: ":8080"
log_level: info
tunnel_domain: <TUNNEL_DOMAIN>
tls:
  cert_file: /data/tls.crt
  key_file: /data/tls.key
routes:
  echo: http://hello-mcp:9000
```

Routing is a subtraction followed by a lookup. The proxy strips `tunnel_domain` from the incoming hostname, and what remains is the subdomain it searches for in `routes`. A request to `echo.<tunnel-domain>` leaves `echo`, which maps to `http://hello-mcp:9000`. Because the lookup depends on it, `tunnel_domain` is a required key.

The shape of `routes` matters as well. It is a flat map from subdomain to upstream URL and must not be written as a list. Several entries can sit side by side, so a line such as `wiki: http://wiki-mcp.internal:8080` can be kept alongside `echo`.

Each value follows the pattern `scheme://host:port`. The port cannot be omitted, and no path may follow it, since mcp-proxy rejects an upstream value containing a path when it loads the config.